Olu's research assistant watches dozens of repositories, and adding one more suddenly fails although the request looks like all the others. He suspects a bug in his arguments. The server uses the MCP Events extension (SEP-3415, created 2026-10-05, status Final), and the error it returns is `ResourceExhausted` (`-32025`), which means that a server-imposed limit or quota was reached.

The error's `data` payload says which one. `data.limit` names the limit, for example `"subscriptions"`, and `data.max` MAY give the ceiling. Because `data.max` is optional, Olu's code displays the number when present and works without it.

Seeing `"subscriptions"`, he knows the arguments were not the cause; arguments that fail the event's `inputSchema` would produce `InvalidParams` (`-32602`). The number `-32025` was provisional until the SEP's acceptance, so the current MCP specification is authoritative for it.